**Q: We have a lot of route handlers and I suspect a few never check auth. How do I get Claude Code to inspect all of them and double-check what it reports?**

Ask for a dynamic workflow, a script that Claude writes to run many subagents in the background. For auditing many files for the same issue, the workflow fans out one agent per file, then collects the findings and verifies them:

```text
use a workflow to audit every route handler under src/routes/ for missing authentication checks, and adversarially verify each finding before reporting it
```

The last clause asks for the verification step, so each finding is challenged before it reaches you. Swap in your own directory and the issue you care about. On the Pro plan, first enable the Dynamic workflows row in `/config`.